**`Agent terminated early due to an API error`**

This Claude Code message reports that a subagent, a helper agent to which Claude delegates a task, stopped before finishing because its API request failed terminally. Typical causes are a reached usage limit or exhausted retries for a server error. The underlying error follows the colon:

```text
Agent terminated early due to an API error: <error detail>
```

The message requires Claude Code v2.1.199 or later. In earlier versions, the API error text was handed to Claude as if it were the subagent's result.